Gareth runs the network at a design agency, where all outbound traffic passes through a proxy. A developer told him she could no longer follow her Claude Code session from her phone: it had worked last week, and after an update it stopped with an error.

The feature she uses is Remote Control, which links a session to a phone or browser. Claude Code 2.1.326 (November 16, 2026) changed how Remote Control connected through a proxy: its requests began using a CONNECT tunnel. A proxy that refuses CONNECT stops Remote Control with an error, which matches her symptom. Gareth should look at whether his proxy rejects CONNECT requests, since Remote Control on that version needs the proxy to accept them. The developer can run `claude --version` to confirm that her machine has reached 2.1.326.